**Q: I need to build a new DataHub connector and would like a design written down before I code. Does the DataHub Skills plugin help at that stage?**

Yes. The DataHub Skills plugin in the Claude marketplace includes a skill named `datahub-connector-planning`, which plans new DataHub connectors. According to the plugin's listing, it works in three parts. It classifies the source system, meaning the system that the connector is being built for. It researches that system, using either a dedicated agent or inline research. It then generates a blueprint file called `_PLANNING.md`, which includes the entity mapping and the architecture for the connector.